**Matching events and typing your own values in Go SDK v2**

An agent message from a beta Claude Managed Agents session is recognized in Go SDK v2 by the literal `"agent.message"`, which replaces the deleted enum constant:

```go
// Before
case string(anthropic.BetaManagedAgentsAgentMessageEventTypeAgentMessage):

// After
case "agent.message":
```

If your program also stored the type in its own struct field, variable or function parameter, redeclare it with whatever type the SDK field has now. For this event that is `constant.AgentMessage`, and you obtain its value from `constant.ValueOf[constant.AgentMessage]()`.